Kwame coaches a youth chess team and linked a Discord bot to Claude Code. It works with the default setting, where strangers who message it receive a code, and he asks whether he can just leave it that way.

The `/discord:configure` skill in the Discord plugin from Anthropic's `claude-plugins-official` repository says no. It instructs Claude to "Push toward lockdown — always." The goal for every setup is the `allowlist` policy with a defined list of people. The default `pairing` policy exists only as a temporary way to capture Discord snowflakes, the user IDs of people whose IDs are not yet known. Once those IDs are recorded, pairing has done its job and should be turned off.

The skill tells Claude never to frame `pairing` as the correct long-term choice and not to skip the lockdown offer, so Kwame can expect to be offered the switch.